**Q: Content areas the Pitch Agent's pitch-deck skill looks for on a template slide?**

Eight kinds, according to the skill's Content Mapping Reference in Anthropic's `anthropics/financial-services` repository, which has Claude scan every slide for them:

- Title/header placeholders, where slide titles go.
- Subtitle/definition areas, for secondary headers or definitions.
- Content boxes, the main content areas, which may have label sidebars.
- Table placeholders, designated for tabular data.
- Chart/visual areas, for charts, diagrams or images.
- Metric callout boxes, which highlight key figures.
- Footnote/source bars, the bottom areas for citations and notes.
- A logo placeholder, usually in the top-right corner.

This scan is the first of three steps in analyzing a template's structure before any content is placed in it.